**Q: Which activity types cover changes to RBAC groups? I only want group events, not the whole feed.**

Pass the group types to the `activity_types[]` filter on the Claude Compliance API's `GET /v1/compliance/activities` endpoint. For role-based access control (RBAC) groups, the accepted values include:

- `group_member_removed`: one or more members were removed from a group.
- `group_updated`: a group was updated, by an RBAC admin or by SCIM provisioning.
- `group_viewed`: a group was viewed.
- `group_visibility_updated`: a group's visibility policy was updated.
- `group_project_shares_revoked` and `group_skill_shares_revoked`: a group's project shares or skill shares in one organization were revoked in bulk.

This list isn't complete, since types such as `group_created` and `group_member_added` exist too. `activity_types[]` cannot be combined with `exclude_activity_types[]`.

```
GET /v1/compliance/activities?activity_types[]=group_updated
```